**Interview questions on diagnosing Managed Agents secrets, with strong answers**

These questions concern `environment_variable` vault credentials in Claude Managed Agents (beta), where the sandbox receives an opaque placeholder instead of the secret.

*A partner's request log shows the placeholder text. What are the possible causes?*
There are two. The partner's host may be missing from `allowed_hosts` in the credential's `networking` block, which selects the destinations that get the secret. Or the placeholder sat in a part of the request that `injection_location` has disabled. The two settings are independent, and a placeholder in a disabled location is forwarded as is, neither replaced nor removed.

*The host is listed, and the client sends a form-encoded token request. What do you ask next?*
Ask where the credential was made. The Claude Console enables header injection alone, so a secret carried in the body goes out as placeholder text and the service rejects it with its own authentication error. Updating the credential with `{"injection_location": {"body": true}}` fixes it, as does enabling body injection in the Console form at creation.

*A CLI complains about a malformed key before it sends anything. Is the stored value wrong?*
Not necessarily. Substitution takes place at egress, so a startup format check examines the placeholder and might reject it. Suitable clients pass the value along verbatim in an enabled location.

*The credential was accepted on creation. Does that rule out a bad key?*
No. Values are saved as supplied and go unvalidated until a session runs. An invalid one produces an emitted authentication or downstream error, and that error does not block the session from continuing.